**Is the Evidence Skills plugin in the Claude marketplace an official Evidence.dev release? I saw a verified label on it and assumed so.**

No, the skills are unofficial. Evidence Skills by Devkind is made by Devkind, and its listing in the Claude marketplace describes the contents as "Unofficial Agent Skills for Evidence.dev by Devkind." The label you noticed reads "Anthropic verified," so the name on that mark is Anthropic's.

Three parties appear in the listing, each in a different role. Devkind is the maker of the plugin, Evidence.dev is the product that the Agent Skills are about, and Anthropic is the company named in the verification mark. The skills are intended for AI coding agents.